**Newbie question: will the CKEditor plugin for Claude give me one generic set of steps, or do I have to explain my whole project first?**

According to its listing in the Claude marketplace, the CKEditor plugin knows how to detect the setup of your existing project. It looks at three things the listing names: your Node version, your bundler and your framework. It then tailors the steps for integrating CKEditor 5, the rich-text editor, to what it finds. The instructions are meant to fit the project you already have, whether that is vanilla JavaScript or a framework such as React, Vue or Angular.